A credit analyst at a commercial lender spends a full working week preparing each lending write-up. He asks his manager whether any financial firm has shortened that job with AI, and by how much.

According to Anthropic's Claude enterprise solutions page, Moody's, a large North American financial services company using Claude Platform, cut credit memo prep time from 40 hours to 2 minutes with Claude-built agents. Anthropic labels the result 1,200× faster. Moody's framed the work around trust: "As AI becomes the interface for decisions, trust becomes the standard. Moody's decision-grade connected intelligence is key to unlocking AI for high‑stakes credit and compliance decision‑making." The time figures are as Anthropic reported them, and the claim about decision-grade connected intelligence is Moody's own.